**One yes can trust a whole repository**

When a Claude Code plugin sits inside a git repository, approving it for evaluation marks the full repository as trusted, and interactive `claude` sessions treat it as trusted too. The approval is requested before Claude Code loads any file from a directory that isn't trusted yet. You give it by answering yes to `Trust this plugin directory?`, which `claude plugin eval` shows in Claude Code v2.1.269 or later.